**Q: I ran the Claude Security plugin with some uncommitted edits lying around. The report will list which files were uncommitted, won't it?**

It won't. The plugin's report spec tells the Security Lead, the agent that writes `CLAUDE-SECURITY-RESULTS.md`, to read `revision.dirty` in the run directory's `scan-meta.json` and handle three cases in the report's opening paragraph. On `true`, the report says that the repository's working tree held uncommitted changes or untracked files. Which ones is not recorded, so the agent must never name or explain them. On `null`, the report says that the tree state could not be determined. For any other value it says nothing about the matter. If your edits set the flag to `true`, expect a general statement and no file list.